Having inherited a project from a departed colleague, Amara wants to learn which kinds of Anthropic notifications her organization receives and where they go, without guessing from old notes.

Two read-only attributes of `anthropic_beta_organization_webhook`, a data source in the Anthropic Terraform provider (public beta), answer this for a webhook endpoint owned by the organization. `enabled_events` is a Set of String holding the event types delivered to the endpoint. `url` is the HTTPS URL that deliveries are sent to, and it is a String marked Sensitive. Amara reads the endpoint by its ID and outputs the event types:

```hcl
variable "endpoint_id" {
  type = string
}

data "anthropic_beta_organization_webhook" "inherited" {
  webhook_endpoint_id = var.endpoint_id
}

output "events" {
  value = data.anthropic_beta_organization_webhook.inherited.enabled_events
}
```